Claude Security, Anthropic's product that scans a codebase and generates targeted patches, is being slotted by teams into workflows they already run, according to Anthropic. The company names three: AppSec (application security) review, triage, and detection. Anthropic says teams are doing this "without ripping anything out". The claim appears on the page for the webinar "Claude Security: Putting Claude to Work for Defenders", under the topic "Where it fits in your stack".